**Q: I'm building an agent, and I figure that cutting off its network access is enough of a sandbox. Do I really need to restrict the filesystem too?**

According to Anthropic, you do. Its October 8, 2025 article on Claude Code security says that effective sandboxing requires both filesystem isolation (limiting the agent to specific directories) and network isolation (limiting it to approved servers). Without filesystem isolation, a compromised agent could easily escape the sandbox and gain network access. The reverse gap matters as well: without network isolation, a compromised agent could exfiltrate sensitive files such as SSH keys. Anthropic says that using both techniques is how it provides a safer agentic experience for Claude Code users.